Does a 128k-token answer from a Claude 4+ model require a beta? It does not: that output length is native on those models, so C# code can leave out any `output-128k-*` beta header and has no reason to switch to `client.Beta.Messages` for it. Two things are needed in the Anthropic C# SDK. The request goes through the streaming path of `client.Messages`, and its token limit is raised with this property:

```csharp
MaxTokens = 128000,
```